Claude Science keeps your data loaded from one step to the next while Claude works. You can build on earlier results or try new ideas without waiting for large files to load again. When a chat is idle, data held in memory may be cleared, and Claude can load it again. Data stays loaded longer when code runs on your own computer.